# Why every item came from one place

A product counsel at a software startup listed several regulators to watch but never entered any feed addresses. Every item in his first update came from the Federal Register, and he wants to know why.

The reg-feed-watcher skill, part of the regulatory-legal plugin in Anthropic's claude-for-legal repository, reads its feed configuration from the plugin's CLAUDE.md. When that configuration is empty, the skill tells Claude to run only the free Federal Register API and to append this explanation: "This output used only the free Federal Register API because your configuration doesn't list direct RSS or paid feeds."

The same note gives two routes for adding feeds. One is the command `/regulatory-legal:cold-start-interview --redo`. The other is editing `~/.claude/plugins/config/claude-for-legal/regulatory-legal/CLAUDE.md` and listing the feeds there.